Before a workload identity federation rule in the Claude API mints a token for a given workspace, its target service account may need to belong to that workspace. Membership in the default workspace is implicit. Whether the check applies depends on how the `BetaFederationRule` (a beta object) is enabled: it is skipped for a rule bound solely through the legacy `workspace_id`, and enforced for rules enabled via `workspace_ids` or `applies_to_all_workspaces`.